Which change should come first when subagents are being merged or folded into a main agent? The person gets a specific answer tied to measurements: one change taken from the worklist, the reason for choosing it, and what the scores from the unchanged system say about it, for instance the failing task it is expected to fix. That answer is the Recommend part of the check-in ending Step 1: Baseline in the GitHub repository anthropics/single-agent-loop-kit.